**Long pages are flooding my agent's context, and I also want an ad host blocked. Do I need two separate configs for that?**

One entry is enough. In Claude Managed Agents (beta header `managed-agents-2026-04-01`), the `web_fetch` entry in the `configs` of `agent_toolset_20260401` accepts both settings together. In Python:

```python
tools = [{
    "type": "agent_toolset_20260401",
    "configs": [{
        "name": "web_fetch",
        "blocked_domains": ["ads.example.com"],
        "max_content_tokens": 50_000,
    }],
}]
```

`blocked_domains` keeps the tool from ever reaching `ads.example.com`. `max_content_tokens` caps how much fetched page content is included in the context, 50,000 tokens in this case, and must be a positive integer. Pass the list as `tools` to `client.beta.agents.create`. The same entry can't also have `allowed_domains`.